"More budget" and "more access" are two requests during a Claude Enterprise incident, and each has its own mechanism. If the responder only needs room to spend, raising the cap is sufficient, and that is done with the Spend Limits API. If the responder also needs to reach things their usual role does not cover, the answer is temporary membership, lasting for the incident's duration, in a group whose custom role grants that access. This is the incident-responders group, and it should be set up before any incident begins.